**Which parts of a Managed Agents setup are readable in the state file?**

*Agents, tools, memory, skills, vaults, deployments. Anthropic Terraform provider. Quick rundown, please.*

Four kinds of content are stored in plain text in Terraform state:

* Agent system prompts
* Custom tool schemas
* Memory content
* Skill files written inline with the `content` argument

A skill file supplied through `source`, a path on disk, is stored only as a hash.

Two things stay out entirely: vault credential secrets and a deployment's GitHub repository token. These are write-only arguments, which Terraform sends to the API but never keeps in state or plans. Plan output shows the same values as state, so prompts and memory content can appear in CI logs unless marked sensitive.